The qpdf command-line tool can split a range of pages out of a PDF and save it as a new file. Anthropic's pdf skill (GitHub repository anthropics/skills) gives two examples on the same input. The first writes pages 1-5 to pages1-5.pdf, and the second writes pages 6-10 to pages6-10.pdf.

```bash
qpdf input.pdf --pages . 1-5 -- pages1-5.pdf
qpdf input.pdf --pages . 6-10 -- pages6-10.pdf
```